The most recent activities arrive last in an incremental (`before_id`) read of the Compliance API Activity Feed. A request returns the page next to the cursor it was given, so a job that quits after one response has skipped the newer pages, which wait until the loop completes or the job runs again. The field that signals the end is `has_more`: keep paging as long as it is `true`, and save the cursor once it turns `false`.